**Q: I keep getting msg_type 12 from the Zoom RTMS server. What is it, and do I have to do anything?**

That message is a Keep Alive Request, the server's heartbeat ping, and answering it is mandatory. Whenever msg_type 12 arrives, the client must send back a Keep Alive Response, msg_type 13. The RTMS connection reference in the partner-built Zoom Plugin for Claude shows a handler in which the reply echoes the `timestamp` from the request:

```javascript
ws.on('message', (data) => {
  const msg = JSON.parse(data);
  
  if (msg.msg_type === 12) {  // Keep Alive Request
    ws.send(JSON.stringify({ 
      msg_type: 13,  // Keep Alive Response
      timestamp: msg.timestamp 
    }));
  }
});
```

The direction is fixed: type 12 goes from server to client, and type 13 goes from client to server.